A finance manager at a design agency is considering moving the company off its Claude Enterprise plan. Before deciding, she asks the Primary Owner whether Claude will keep refusing the Microsoft 365 files marked "Board Drafts."

Those refusals come from sensitivity label blocking, where an Owner or Primary Owner picks Microsoft Purview sensitivity labels that Claude shouldn't work with. The feature is in beta for Enterprise plans only. If an organization moves off the Enterprise plan, label blocking is no longer available to it. The same happens if the organization enables HIPAA.

In either case nobody can add labels, and the labels already on the list may not be blocked, so the agency couldn't count on those files being refused. Removing labels from the list still works: open "Blocked sensitivity labels" under Organization settings > Data and privacy and remove each one.